Before a deal can be tracked, its basic profile has to be on record. That profile covers a name or code name written as "Project [Name]", the seller or buyer who is the client, deal type, role, stage and key dates. Size is recorded as expected enterprise value, and staffing as the managing director (MD), vice president (VP), Associate and Analyst assigned. Claude is instructed to gather these fields in Deal Setup, Step 1 of the deal-tracker skill in Anthropic's anthropics/financial-services investment-banking plugin.